AWS credentials can be handed to a container directly as environment variables, with no credentials file mounted. The access key travels in `AWS_ACCESS_KEY_ID`, the secret in `AWS_SECRET_ACCESS_KEY`, and the session token in `AWS_SESSION_TOKEN`. Two further flags select Bedrock and the `us-west-2` region:

```bash
-e API_PROVIDER=bedrock \
-e AWS_ACCESS_KEY_ID=$AWS_ACCESS_KEY_ID \
-e AWS_SECRET_ACCESS_KEY=$AWS_SECRET_ACCESS_KEY \
-e AWS_SESSION_TOKEN=$AWS_SESSION_TOKEN \
-e AWS_REGION=us-west-2 \
```

Placed in the `docker run` command, these five flags make up Option 2, "Use an access key and secret", for running the Anthropic Computer Use Demo on Bedrock.